SEP-2260, a Model Context Protocol (MCP) proposal created 2026-02-16, warned about short timeouts enforced by infrastructure such as load balancers. When a server sends a nested request inside a client request and waits for the user, such a timeout may end the connection before the answer arrives. For the Streamable HTTP transport, SSE keepalive mechanisms at the transport level SHOULD be used to keep connections alive and reset timers. In addition, `ping` requests, MCP's liveness check, MAY be used for protocol-level responsiveness checks.